**Public plugin marketplace: not part of Claude for Government**

A public plugin marketplace is not included in Claude for Government. Plugins are packages that add capabilities such as skills, slash commands, sub-agents, and hooks to Claude, and in this deployment the organization's administrators are the ones who add the organization's plugins. A Claude Desktop user therefore finds the plugins that administrators have made available, with no built-in public catalog to browse.